Samuel is a blind backend developer whose team has just adopted Claude in VS Code. He expects to spend his first hour searching the settings for an accessibility switch, as he has with other tools.

The chat panel of the Claude Code VS Code extension needs no such switch. On extension version 2.1.236 or later, it works with screen readers without any setup, so Samuel only has to confirm that his extension is at least that version.

The terminal interface is handled differently. If Samuel runs the Claude Code CLI (the command-line interface started with `claude`), he has to turn on the CLI's own screen reader mode, which is separate from the chat panel's support.